**Letter to a new administrator: before your first Claude CMEK project on Azure**

Dear colleague,

You've inherited the job of putting our Claude data under a customer-managed encryption key (CMEK) held in Azure Key Vault. Claude Platform and Claude Enterprise both support this, and the work has three parts: create a key in our own vault, give Anthropic access to it, and put it to use in Claude.

Don't open Azure yet. Three organization-level conditions come first: CMEK must be turned on for the organization, the Compliance API must be on, and Anthropic must have approved the organization for Access Transparency. On Claude Platform you also need a workspace that retains data. Pick a new one if you can, because anything already stored in a workspace remains under Anthropic's key.

Next, check who holds which role. The Claude side needs an Organization Admin on Claude Platform, or an Owner or Primary Owner on Claude Enterprise. Enterprise owners should also learn beforehand which features turn off or change under CMEK. The Azure side needs permission to create keys in the vault and assign RBAC (role-based access control) roles on it. It also needs the ability to create service principals in the Entra tenant, which comes from Application Administrator, Cloud Application Administrator, or an equivalent custom role.

If you use Claude Code, it can set the feature up for you. Give it this prompt:

```text
/claude-api help me configure a customer-managed encryption key with Azure Key Vault
```